**What `bind source path does not exist` can signal**

`bind source path does not exist` is a Docker message that can appear on a Docker Compose install of a Claude Enterprise MCP tunnel when all of the `data/` directory was lost. If that is what happened, create the data directory again as the first task. Work on a server certificate that expired or didn't renew begins only after `data/` is back.